`{.data.tls\.crt}` is the JSONPath that pulls the server certificate out of the `mcp-tunnel` Secret on a Helm install of a Claude Enterprise MCP tunnel. During a certificate authority (CA) replacement, the decoded certificate is piped to `openssl verify`, and `&&` lets the restart run only after a pass. The first line applies to a setup-created CA, and it overwrites any `ca.crt` in the current directory.

```bash
kubectl -n mcp-tunnel get secret mcp-tunnel -o jsonpath='{.data.ca\.crt}' | base64 -d > ca.crt
kubectl -n mcp-tunnel get secret mcp-tunnel -o jsonpath='{.data.tls\.crt}' | base64 -d |
  openssl verify -no-CApath -no-CAstore -CAfile ca.crt &&
  kubectl -n mcp-tunnel rollout restart deployment/mcp-tunnel &&
  kubectl -n mcp-tunnel rollout status deployment/mcp-tunnel
```